**Q: Just checking my understanding: after scArches fine-tuning, my new cells end up in the same latent space as the reference cells, correct? How do I plot them?**

Correct. The scArches reference in the scvi-tools skill of Anthropic's bio-research plugin states that query cells, the new cells being mapped, are embedded in the same space as the reference. You retrieve that embedding from the fine-tuned model with `get_latent_representation()` and store it in `adata_query.obsm["X_scVI"]`. For the plot, scanpy (imported as `sc`) computes neighbors on that representation, then computes and draws a UMAP.

```python
adata_query.obsm["X_scVI"] = query_model.get_latent_representation()

sc.pp.neighbors(adata_query, use_rep="X_scVI")
sc.tl.umap(adata_query)
sc.pl.umap(adata_query, color=['cell_type', 'batch'])
```

This example colors the cells by `cell_type` and by `batch`.